**I added the block-on-failure option to a hook and now my query dies immediately, before any prompt goes out. What's happening?**

When a Claude Agent SDK hook matcher sets `onFailure: "block"` (`on_failure="block"` in Python) and the query can't honor it, the query fails at startup and sends no prompt. The error text tells you which of two cases you hit:

- **`does not honor`**: Claude Code doesn't support the option. Update Claude Code, or remove the option.
- **`did not register your hooks`**: the session was already running and didn't register your hooks. Start a new session.

On the SDK side, the option, which blocks an action when its hook callback fails, requires TypeScript Agent SDK v0.3.317 or later, or Python Agent SDK v0.2.177 or later.